**`served_version_id`: conditions and cost of a rollback**

`served_version_id` selects the served version of a plugin, the one that members get, in Claude Platform's Plugins API. When a content scan withholds a plugin, setting this field to an earlier version gives the plugin back to members. The rollback applies to an organization-owned plugin in a `manual` marketplace, and the earlier version must be one whose scan does not withhold the plugin. The change pins the plugin permanently, which means that the fix you upload afterward is served only when someone chooses it.